`auto` on an `mcp_toolset` carries a risk worth weighing in Claude Managed Agents. An `mcp_toolset` grants access to the tools of a connected MCP server, and under `auto`, where the server evaluates each call and may run it, calls to that third-party service can execute with no one reviewing them. The recommendation to use `auto` concerns the built-in agent toolset. An MCP toolset is best kept on its default, `always_ask`, which pauses for approval, unless fewer approvals are specifically wanted.